A creator who needs to judge both their own pieces and an AI's output needs explicit standards to judge them by. Building those standards takes three skills: describing the practice, converting the descriptions into standards, and trying the standards out on work the creator made earlier. The description spans what is made, how it is made, and how the creator works. Claude Academy teaches these skills in the Description and Discernment lesson of "AI Fluency for Creative Work".